A return to the earlier paid plan at the earlier rate, unless the user cancels, is what awaits a participant who was paying before receiving 6 free months of Claude Max from Anthropic. Participants without a prior paid plan go back to the free plan instead. An email from Anthropic arrives before the complimentary subscription ends. These are the end-of-term rules of the Claude for Open Source Program.